**Borrowing helpers from the neighboring repository**

Kwame is fixing a storefront that depends on a shared design library kept in a separate folder. The library comes with useful Claude Code helpers, and he has been copying their files into the storefront by hand.

Adding the directory removes that chore. The helpers are subagents, specialized assistants defined in Markdown files. When you add a directory with the `--add-dir` flag or the `/add-dir` command, Claude Code also loads that directory's `.claude/agents/` folder. Those definitions become available alongside the project's own subagents, so Kwame keeps the storefront's helpers and gains the library's.

If he wants to share subagents across projects without using `--add-dir`, two other routes exist: put the files in `~/.claude/agents/`, which serves all of his projects, or distribute them through a plugin.